`build-manifest.mjs` is the script that the `claude-for-msft-365-install` plugin uses to generate Claude Office add-in manifests from the org-wide values. It produces one file per Office host:

```bash
node "${CLAUDE_PLUGIN_ROOT}/scripts/build-manifest.mjs" office  manifest.xml         <key>=<value> ...
node "${CLAUDE_PLUGIN_ROOT}/scripts/build-manifest.mjs" outlook manifest-outlook.xml <key>=<value> ...
```

The `office` run writes `manifest.xml` and the `outlook` run writes `manifest-outlook.xml`. Each generated file is then checked with `npx -y office-addin-manifest validate <file>`.